A director of engineering at a payments firm has to brief her board next week. She wants a first-hand account from a company that lets AI coordinate very large code changes, and she wants it to cover risk as well as speed.

Anthropic published such an account on October 8, 2026, in its Perspectives category, under the title "How Block orchestrates Claude Fable across thousands of pull requests." It is an interview with Bradley Axen, Head of AI Capabilities at Block, the company behind Square and Cash App. Axen discussed three subjects: how frontier models like Claude Opus 5 and Claude Fable 5 transformed what it means to be an engineer, how Block applies agent orchestration patterns with Fable, and the role of safeguards when every employee has access to frontier models. Orchestration here means one model directing the work of others.